Aisha is building a Terraform module for a retail chain that reports why Claude is on or off in a Slack workspace and who picked the place its sessions run. Before writing it, she needs the full list of levels an answer can point to.

In the Anthropic Terraform provider (public beta), the `anthropic_beta_claude_tag_slack_workspace` data source describes these origins in `sources.enabled` and `sources.environment_id`. The `enabled` setting says whether Claude is on, and `environment_id` identifies the environment or self-hosted runner pool for its sessions. For both, the nearest settings level that sets the value decides.

Each of the two `sources` members has the same six read-only members, one per possible settings level:

- `default`
- `slack_channel`
- `slack_default`
- `slack_grid_channel`
- `slack_parent_channel`
- `slack_workspace`

Because the shape is identical, Aisha can apply one piece of logic to both settings.